Nine minutes is the time to plan for when reaching the end of Teaching AI Fluency on Claude Academy, since that is the length shown for the course quiz. The 9-minute listing applies to 12 questions on teaching the 4Ds, the Delegation-Diligence and Description-Discernment loops, and the course's assessment and assignment strategies.